All of Chidi's company repositories live on a self-hosted Git server, yet teammates keep noticing a GitHub setup command in Claude Code and asking whether they should run it. He has pinned a note in the team chat telling them to ignore it.

The command is `/install-github-app`, and setting `DISABLE_INSTALL_GITHUB_APP_COMMAND` to `1` hides it:

```bash
export DISABLE_INSTALL_GITHUB_APP_COMMAND=1
```

Adding that line to `~/.bashrc`, `~/.zshrc`, or another shell profile applies it to every session.

Not everyone needs the variable. Claude Code already hides `/install-github-app` when it is used with a third-party provider, namely Amazon Bedrock, Google Cloud's Agent Platform, or Microsoft Foundry, so Chidi's colleagues on those providers have nothing to change.